**We moved our OpenAI code to the Responses API. I assume that works against Claude's OpenAI-compatible endpoint as well?**

No, that assumption doesn't hold. Claude's OpenAI SDK compatibility layer has no support for the Responses API (`POST /v1/responses`). The endpoint to use is Chat Completions (`POST /v1/chat/completions`), so code written for Responses has to be converted before you test Claude with it. In the OpenAI Python SDK, with a `client` whose base URL is `https://api.anthropic.com/v1/`, a Chat Completions call looks like this:

```python
response = client.chat.completions.create(
    model="claude-opus-5-6",
    messages=[{"role": "user", "content": "Who are you?"}],
)
```